**Disconnecting a Microsoft Entra tenant from Claude**

Disconnecting the tenant stops the blocking of every Microsoft Purview sensitivity label that a Claude organization has chosen. Sensitivity label blocking, in beta for Enterprise plans, keeps Claude from working with Microsoft 365 content that carries those labels, and it relies on a connected Microsoft Entra tenant. Two things outlast the disconnection. If a second Claude organization is connected to the same tenant, its labels remain blocked in the Microsoft 365 connector. The approval that Claude received in Microsoft Entra also remains until someone removes it in Microsoft Entra.